A solutions architect keeps three copies of the same JSON payload, one for each cloud route her customers use, and worries that they will drift apart.

One copy is enough for the beta Create Environment endpoint (`POST /v1/environments`). Anthropic's examples for the Claude API, Claude Platform on AWS and Google Cloud (Anthropic managed) send an identical body:

```json
{
  "name": "python-data-analysis",
  "config": {
    "type": "cloud",
    "networking": {
      "type": "limited",
      "allow_package_managers": true,
      "allowed_hosts": ["api.example.com"]
    },
    "packages": {"pip": ["pandas", "numpy"]}
  },
  "description": "Python environment with data-analysis packages."
}
```

The URL, the authentication method and the way of naming the workspace differ:

- **Claude API:** host `api.anthropic.com`, with `Authorization: Bearer $ANTHROPIC_API_KEY`; the example names no workspace.
- **Claude Platform on AWS:** host `aws-external-anthropic.$AWS_REGION.api.aws`, AWS SigV4 signing, and the workspace in the `anthropic-workspace-id` header.
- **Google Cloud (Anthropic managed):** host `claude.googleapis.com`, a bearer token from `gcloud auth application-default print-access-token`, and the project and workspace ID in the URL path.